Halfway through the month, an agency's finance manager wants to know which clients are burning through their advertising money too fast and which will finish with budget unspent. Checking every account by hand would take her most of the day.

The Windsor.ai for Social Ads plugin for Claude offers a command for this check:

```
/pacing
```

It shows month-to-date ad spend against budget for every connected account, client or brand. Alongside those figures, it identifies the ones projected to over- or under-spend. That gives the finance manager two views: what has been spent so far this month relative to each budget, and which clients are heading off target in either direction. Coverage extends to what is connected, so each client's ad accounts need to be connected through Windsor.ai to appear.